`CMA_MAIL__HOST` and `CMA_CONSOLE__URL` are two examples of the environment variables that match the email settings of a self-hosted Claude Managed Agents server: the first corresponds to `mail.host` and the second to `console.url`. All seven email settings have such a variable. Docker Compose and Kubernetes deployments nevertheless use the settings file for everything except the password, which is set as `CMA_MAIL__PASSWORD` in the server's environment.